**Names that break the rules for an EFS bucket**

`acme.claude.retention` has dots, `Acme-Retention` has uppercase letters, `acme-retention-` ends with a hyphen, and `ab` is shorter than the 3-character minimum (the maximum is 63). None of them is valid for an Amazon S3 bucket registered for customer-owned storage in Enterprise Frontier Safeguards (EFS, beta). A well-formed name must also be unique globally, and when the setup file creates the bucket, it shouldn't repeat the name of one of your existing buckets. These limits govern the `bucket_name` field of `provider_config`.